The handover note at a regional theater reads, "The program-notes generator runs on our Developer API key." The intern taking over wants to see which of these the theater has, and to understand what the long string in the server's settings actually does.

That string is an API key: a secret that someone creates and that the code sends along with each request to the Claude API. The generator includes it every time it asks Claude for text.

The naming differs slightly in the Claude Console (`platform.claude.com`). There, a Developer API key goes by the shorter label "API key," and the **API keys** page is the list the intern wants. It should not be confused with an Admin API key, the other kind, which manages and reports on an organization and can't call Claude.